**Fewer preparation steps for a hosted picture**

Anthropic's vision example for the Claude Messages API shows one hosted JPEG prepared in two ways. One way fetches the bytes and encodes them as base64 before building the request. The other skips the fetching and encoding, and writes the image's web address straight into the image block. In Python, with the address stored in `image_url`, that shorter version is:

```python
{"type": "image", "source": {"type": "url", "url": image_url}}
```

Passing the address as is, inside `source`, is the `url` source type.